With one planning cycle's worth of attention to spend, a chief executive is torn between adding an AI feature for customers and overhauling how work gets done inside the business. Shachar Hirshberg, co-founder and CEO of Artemis Security, argued for the internal overhaul in "The Claude Code guide for startups" (August 20, 2026).

"Everyone's racing to build AI products. Far fewer are rebuilding how their company actually runs. The second one is the bigger unlock," he said. He described Artemis Security as running as "an AI-native company, not a company that happens to use AI." By his account, that raises the company's velocity and allows it to help customers stop attacks at machine speed. An executive who accepts Hirshberg's reasoning would put the cycle into rebuilding the company's own operations around AI.